Gabriel, a consultant, has an SSH key registered with GitHub, but his access to a client's private plugin repository was set up with `gh auth login`. He wants Claude Code to fetch that repository over HTTPS and can't see where the short address lets him choose.

When a private marketplace (a plugin catalog that needs credentials to clone) is given as GitHub `owner/repo` shorthand, Claude Code picks the protocol. It first checks whether the SSH key authenticates to `github.com`. If the key does, the clone goes over SSH, and if it doesn't, the clone goes over HTTPS.

Setting `CLAUDE_CODE_PLUGIN_PREFER_HTTPS=1` skips that check and always clones over HTTPS:

```bash
CLAUDE_CODE_PLUGIN_PREFER_HTTPS=1 claude plugin marketplace add your-org/plugins
```

Over HTTPS, Gabriel's git credential helpers apply, and Claude Code never prompts for a credential.